Google Application Default Credentials supply the `ant` CLI's credential whenever the CLI uses its settings for Claude Models on Google Cloud (Anthropic managed). Those settings are the project, the workspace ID and the location, given through `--google-cloud-*` flags or `ANTHROPIC_GOOGLE_CLOUD_*` variables. Any one of the three is enough for the CLI to use them. In the CLI's credential order, they rank after the Workload Identity Federation environment variables and before the active profile.